Whether a Claude API request needs the beta header for billing linked customers depends on one thing: the presence of a `billing_policy` field in its body. That field selects the payer under Linked billing, a beta feature that lets customers pay through their own Claude organization. A request that includes the field must carry the beta header, and a request that omits the field can go without it. The beta header value to send is:

```
user-profiles-billing-2026-10-01
```